**Q: We're rebuilding a landing page. What does the `content-creation` skill in Anthropic's marketing plugin say belongs on it, top to bottom?**

The skill lists seven elements. A headline states the primary benefit in under 10 words, and a subheadline elaborates with supporting context. The hero section combines those two with the primary call to action (CTA) and a supporting image or video.

Next come 3-4 benefit-driven value propositions with icons or images, then social proof such as testimonials, logos, stats and case study snippets. Objection handling follows, in the form of an FAQ or trust signals. The page closes with a final CTA that repeats the primary one.